**Q: Name format for tools in the agent-sdk-workshop's `TOOL_CATALOG`? Is `mcp_notifications_send_slack_message` right?**

A: Close, but the separators are double underscores. In Anthropic's agent-sdk-workshop, which uses the Python Agent SDK, the convention is `mcp__<category>__<tool_name>`. The `<category>` part is the dict key you use in `TOOL_CATALOG`, the dict in `tool_library.py` that maps each category to its server and tool names. Single underscores inside the tool's own name stay as they are, so yours becomes:

```python
"mcp__notifications__send_slack_message"
```

Because the key is part of the name, the same tool gets a different full name under another category. Registered under the `knowledge` key, it is listed as `"mcp__knowledge__send_slack_message"`, alongside `"mcp__knowledge__search_knowledge_base"` and `"mcp__knowledge__read_document"`.